Tool results can be rejected with 400, or with 400 or 403 when another organization than the session's owns the credential, if they are sent from within a `limited` cloud sandbox. Sending session events is a restricted Claude API call there, with errors rolling out gradually from December 14, 2026. In Claude Managed Agents (beta), this affects a self-hosted worker placed inside such a sandbox, because session events are how the worker sends its tool results.